Two sales managers in different regions ask similar questions about product positioning and want to be sure they are working from the same answer their colleagues see, with a way to check where it came from.

Guru's listing in the Claude marketplace describes how its MCP Server, the connection between Guru and Claude, is meant to handle this. Guru says the server links Claude to the same governed context a company's teams already use. By Guru's account, drawing on that shared context ensures responses that are consistent, cited and explainable. Those three words match the managers' needs: the same answer across regions, a citation they can follow, and a response whose basis can be explained. The claim is Guru's, made on its page at claude.com/marketplace/plugins/guru, where the integration can be added to Claude.